**Q: Fast mode in Claude Code surely supports the newest Opus, right? And it comes out of my subscription like everything else?**

Both assumptions are off. Fast mode, the faster and pricier-per-token configuration you toggle with `/fast`, is supported on the Anthropic API for three models: Fable 5.2, Opus 5.5 and Opus 5. Fable 5.2 and Opus 5.5 have it available, while Opus 5 has it as a research preview. For Opus 5.6 it isn't generally available.

As for billing, fast mode on a subscription plan bills to usage credits only.